Once its input data has to be deleted, an eval can no longer be run again, however realistic those inputs were. Synthetic inputs that the team can keep remain available for a run next quarter, which makes them the better foundation of the two. For this reason the `/claude-api build-eval` workflow, which builds evals for Claude-powered applications, asks about retention policies before it pulls any sample of production transcripts or logs.